Aiko maintains a mobile app. After pushing a one-file change, she reads Claude's summary on her GitHub pull request and sees a sentence with a count that ends "outside the scope of this re-review and not posted". She can't find matching comments anywhere in the diff.

That wording comes from Code Review, the managed service in which Claude reviews pull requests. A later review that starts on its own, for example after a push, focuses on what changed since the last review. The sentence with this ending counts findings on code that hasn't changed since then, and those findings were not posted as comments.

To read them, Aiko posts a new top-level comment on the open pull request, which requires write, maintain, or admin permission on the repository:

```text
@claude review
```

That review covers the whole pull request again.